Elena runs a small online shop and has a scheduled task in Claude Code on the web that prepares a report each morning. Once it broke partway through for several days before she noticed, so she now opens the page daily just to see that it finished.

Scheduled task notifications can cover this case. Claude Code 2.1.353 (December 18, 2026) improved them for Claude Code on the web: a user can also be told when a run starts but then fails.

Two limits apply. Usage limits are left out, so a run that fails for that reason isn't covered. The notice also usually comes once until a run works again. After one failure notice, Elena shouldn't read quiet mornings as a sign of recovery, and she should check the task herself.